# Decision Guide: Subagent, Dynamic Workflow, or Cross-Session Messaging

Three Claude Code features deal with work that happens outside a single conversation thread. The questions below separate them.

**Is a side task filling your conversation with output you will never reread?**
Route it through a subagent. A subagent runs its own loop in an isolated execution context and hands back summarized results. A research task is the classic case: the subagent reads many files, and only the key findings return to you. Subagents also fit parallel tasks and specialized workers.

**Has the job grown beyond a handful of subagents, or do you want findings cross-checked?**
Use a dynamic workflow. This is a script, written by Claude, that runs many subagents in the background and returns one result. An audit of an entire codebase fits well, with a second set of agents verifying each finding that the first set reports.

**Are you running separate sessions yourself, and does one need what another just learned?**
Use cross-session messaging, in which Claude delivers a message from one of your sessions to another while the tasks are in progress. A session that made a change can warn a second session that the change breaks what the second is building on.

| Situation | Feature | What arrives |
| - | - | - |
| Noisy side task, parallel or specialized work | Subagent | A summary |
| More than a handful of subagents, or verification | Dynamic workflow | One result |
| Your own sessions need each other's findings mid-task | Cross-session messaging | A message in the other session |